Lena's freight-quote tool is labelled with two words, "Gets rate." Quotes keep being requested with weights in pounds when her function expects kilograms, and she has been patching this with conversion guesses in her own code.

The place to address it is the optional `description` field of a custom tool in the Claude beta Messages API. Tool descriptions should be as detailed as possible: the more information the model has about what the tool is and how to use it, the better it will perform. Natural language there can also reinforce important aspects of the tool's input JSON schema, such as her unit.

```json
{
  "name": "get_rate",
  "description": "Returns a freight quote for one parcel. weight_kg must be in kilograms, never pounds.",
  "input_schema": {
    "type": "object",
    "properties": {"weight_kg": {"type": "number"}},
    "required": ["weight_kg"]
  }
}
```